**The chat shows a delegation and a result, but none of the web calls in between. Where did those go?**

You're looking at work done by a subagent, which is an agent that Claude delegates a task to during a session in the cloud. For Claude Enterprise chats, the Compliance API's Get chat messages endpoint returns the delegation, its result, and the files and artifacts that the subagent creates or sends.

The subagent's other tool calls, connector and web calls included, are in the remote session transcript. Two limits apply. The transcript doesn't mark those calls as a subagent's. Also, when the subagent itself runs a skill or another subagent, the calls inside that skill or nested subagent are not always returned.